A field sales manager tries to label a conversation with her region's cost code from her phone and finds no way to do it. Her company is on Claude Enterprise, and tagging works on her laptop.

Chat and session tags, which label spend outside projects, don't work on Claude Mobile. They also don't work on:

- Chats in a project, or Claude Code with a project set, since these use the project's tags
- Incognito chats
- Remote Control, self-hosted runners, and Cowork scheduled tasks in the cloud
- Claude for Office, Claude in Chrome, Claude Design, Claude in Slack and Microsoft Teams, Claude Meetings, Artifacts, voice mode, and the Claude API or Claude Console
- Claude Code through Amazon Bedrock, Google Cloud Vertex AI, a gateway, or an API key

Claude Code on the web does accept session tags. For taggable chats, she should use web or desktop.